**Briefing: what a finished 3P update must look like**

The file `skills/internal-comms/examples/3p-updates.md`, part of Anthropic's anthropics/skills repository on GitHub, tells Claude how to write a 3P update. The three Ps are "Progress, Plans, Problems."

**Readers.** Executives, leadership and other teammates are the main audience. They know something about the team's work but lack deep context, and they should be able to finish the update in 30–60 seconds or less.

**Layout.** The guide calls the formatting very strict and says, "Never use any formatting other than this." The update opens with a header line holding an emoji, the team name and, in parentheses, the dates covered. Three labeled lines follow, beginning "Progress:", "Plans:" and "Problems:". The emoji should be fun and should capture the vibe of both the team and the update.

**Process.** Claude reaches the finished update through four steps. It first clarifies scope by confirming the team name and time period. It next gathers information, either from available tools or by asking the user. It then drafts the update according to the strict format. The last step is a review, which checks two things: that the update is concise enough to read in 30–60 seconds, and that it is data-driven.